**Team and Enterprise compared: defaults for installing Claude artifacts as apps**

Anthropic's Claude changelog entry dated November 24, 2026 announced a beta rollout that lets a Claude artifact be installed as a Mac or Windows desktop app with its own icon and window. All plans have the feature in Claude Desktop on those two operating systems, but the Team and Enterprise plans start from different settings.

Two settings are involved. One governs whether artifacts can be installed as apps. The other governs full access to the computer for those apps.

| Setting | Team plans | Enterprise plans |
|---|---|---|
| Installing artifacts as apps | On by default, though some organizations start with it off | Off until an Owner turns it on |
| Full access to the computer | Off until an admin turns it on | Off until an admin turns it on |

The plans differ on the first row. A Team organization has installation switched on by default, with the caveat that some organizations begin with it off. An Enterprise organization begins with it off, and the Owner is the role named as turning it on.

On the second row the plans match. Full access to the computer stays off on Team and on Enterprise until an admin enables it. A Team organization where installing is already on therefore still has full computer access off until an admin acts.

One rule depends on an organization's setup instead of its plan name. Organizations with HIPAA-ready configurations or hybrid deployments can't install artifacts as apps, even though the feature is otherwise offered on all plans.